A nonprofit's volunteer coordinator wants Claude to write a planning document into her workspace and read it back later. Creating the document goes fine, but reading it is blocked for lack of permission.

Writing and reading are separate tools with separate scopes, a scope being a permission that the access token carries. The MCP troubleshooting guide in the partner-built Zoom plugin for Claude (GitHub repository anthropics/knowledge-work-plugins) states the requirements. The `create_file_with_content` tool requires `docs:write:import`, and the `get_file_content` tool requires `docs:read:export`.

Since her read call is the one failing on scope, the coordinator should check her token for `docs:read:export`. Someone with the reverse problem, able to read a file but unable to create one because of a scope failure, would check for `docs:write:import`.